**`memories.delete` as a housekeeping tool (Python)**

`client.beta.memory_stores.memories.delete()` deletes a single memory from a Claude Managed Agents memory store (beta). It is the tool for pruning stale or redundant memories, and the time to use it is before the store hits its 10,000-memory limit. The underlying endpoint is `DELETE /v1/memory_stores/{memory_store_id}/memories/{memory_id}`, and the CLI command is `ant beta:memory-stores:memories delete`.

```python
client.beta.memory_stores.memories.delete(
    mem.id,
    memory_store_id=store.id,
)
```